# Decision guide: which attribute counts users, chats, or plans in Claude for M365 traces

The Claude add-ins for Excel, PowerPoint, Word, and Outlook put several identifiers on `agent.query`, the per-turn root span sent to a custom OpenTelemetry collector. What you can group by depends on how people sign in.

**To identify a person,** use `user.email` or `user.account_uuid` (the Claude account UUID). Both appear with a Claude account, a Claude for Government sign-in, or a sign-in through the Enterprise Admin Console.

**For an approximate count of users,** use `user.bucket`, available under the same three sign-ins. The add-in derives it from a SHA-256 hash of the email as a whole number between 0 and 29. One address always lands on the same number, and the address cannot be recovered from it. Different users can share a bucket, so it cannot name an individual.

**To group by organization or plan,** use `organization.id` (the Claude organization UUID), `org.type`, or `org.rate_limit_tier` (the subscription tier). These require a Claude account or Claude for Government sign-in, and Enterprise Admin Console members do not get them. `org.type` gives the plan, for example `claude_team` or `claude_enterprise`, and is always `external_gateway` for Claude for Government, which never receives `org.rate_limit_tier`.

**To follow activity within one task pane,** use `session.id`. This random value is generated at task pane load and renewed when the chat is cleared, for instance by a new chat, by deleting all chats, or by signing out. Counting distinct values will not count chats, since reopening an earlier chat from the history list leaves the value unchanged.